**Runbook: smoke test for a new project tags integration (Python SDK)**

Run this test before an integration starts writing project tags, the beta labels that group Claude Enterprise usage and cost by claude.ai project.

**1. Confirm the credential.** The endpoints take an Enterprise Admin API key, which the primary owner creates in claude.ai in the organization that holds the projects. Place it in the `ANTHROPIC_API_KEY` environment variable.

**2. Confirm the scopes.** This test only reads, and `GET` requests need `read:project_tags`. The finished integration will also send `POST` requests, which need `write:project_tags`, and it needs `read:analytics` if it gets project IDs from the Analytics API. Check all of these now. An existing Admin API key can't gain a scope, so a missing one means asking for a new key.

**3. Confirm the beta header.** Every request to these endpoints must send `ce-project-tags-2026-10-09` in the beta header. The SDK and the `ant` CLI add it for you, and you need the latest version of whichever you use. Code that calls the endpoints without either tool must send the value itself.

**4. List the tag keys.** A tag key is a reporting category such as `cost_code`.

```python
client = anthropic.Anthropic()

for tag_key in client.beta.organization.apps.project_tag_keys.list():
    print(f"{tag_key.key}: {tag_key.id}")
```

**5. Check the output.** Expect active tag keys in newest-first order, with lines like `cost_code: tkey_011CApj74oBi3YEPAowfXi4W`. The underlying response has a `data` array and `next_page`, and holds up to 20 tag keys unless more are requested. Each entry carries `type`, `id`, `key`, `allow_any_value`, `created_at` and `archived_at`.